Recognizing the same rate-limit group across several Anthropic organizations requires an identifier that stays constant, and an entry's own identifier does not, because each organization has a different one. The group's opaque identifier, such as `rlg_01VPTCmyiu5ZLsWkcxYG2pY8`, is identical in all organizations and never changes. Terraform's `anthropic_workspace_rate_limits` data source returns it as the read-only `id` of each group type under `items.group`: `batch`, `files`, `model_group`, `skills`, `token_count` and `web_search`.